An agency already blocks `*.claude.ai` and `*.anthropic.com` at its perimeter, and the IT director wonders whether adopting Claude for Government means lifting those rules. For the core functions it does not. Sign-in, configuration, and model inference use no hosts under either domain, so sign-in and inference keep working with both blocked.

The block has costs that she must plan for. Automatic application updates for Claude Desktop use hosts under these domains, so an agency that blocks them distributes updates itself. Blocking `*.claude.ai` also blocks `downloads.claude.ai`, which stops Chat conversations, Cowork tasks, and Code sessions from starting on standard-installer devices unless the needed components were already downloaded. Devices with the offline installer variant are not affected by that. On Claude Desktop versions earlier than 1.37937.0, web fetch in Code sessions fails where `api.anthropic.com` is blocked.